Viktor's platform team collects Claude Code's OpenTelemetry events. When a developer says "that last request was slow," he hunts through timestamps to work out which events belong to it.

An identifier on the developer's screen ends the hunt. The Claude Code status line, a bottom bar that prints the output of a script fed with session JSON on stdin, provides `prompt_id`. It is a UUID identifying the user prompt currently being processed, and it matches the `prompt.id` attribute on OpenTelemetry events. The developer reads the value from the bar, and Viktor looks for events with the same `prompt.id`. The field is absent until the first user input, so a freshly started session has nothing to show yet.

```bash
#!/bin/bash
jq -r '"prompt: " + (.prompt_id // "none yet")'
```